While reviewing a student's capstone project, a game development instructor notices that the code enters a live video room first and only afterward attaches the functions that react to what happens there. She wants a reference for the intended order.

The Zoom plugin's Video SDK skill, found in the partner-built section of the anthropics/knowledge-work-plugins repository, gives one in its Unity Lifecycle Workflow. Step 2 of the operational sequence is "Initialize SDK wrapper and event handlers," and joining the session is step 3. The wrapper is the layer through which Unity code uses the Zoom Video SDK, and event handlers are the functions that respond to SDK events. The flowchart shows the same order in finer detail:

```mermaid
flowchart TD
  B[Initialize Unity wrapper] --> C[Bind SDK events]
  C --> D[Join session]
```

To match the workflow, the student moves initialization and event binding ahead of the join.